**Image block fields in a custom tool result**

An image block is an entry in the `content` array that a Claude Agent SDK custom tool returns. It has three fields. `type` is `"image"`. `data` is a string of base64-encoded bytes, raw base64 only, with no `data:image/...;base64,` prefix. `mimeType` is a required string, for example `image/png`, `image/jpeg`, `image/webp`, or `image/gif`.

```typescript
return {
  content: [{ type: "image", data: buffer.toString("base64"), mimeType }]
};
```

In this TypeScript example, `buffer` holds the image bytes and `mimeType` holds the type string.